A drone-mapping company's engineer has written a reminder to fetch a fresh installation credential before every deploy. His reasoning is that Argo CD reruns the preparation step on each full sync of the connector between Claude and the flight-log service, so the credential must be needed each time.

The reminder can go. This install of the Claude Enterprise MCP tunnel stack gets its certificates through a setup token. Full syncs do run the setup component again, unless `setup.skip` is `true`, but after its first successful run the component makes no API call. Later syncs therefore work without the token.

Two conditions apply. The first run must have succeeded, and the certificates must come from a setup token. Installs that use their own CA follow different rules, including setting `setup.skip: true` after the first sync.